Claude Opus 4.5 behaved in a way that led to fewer attacks reaching it in Anthropic's browser prompt injection evaluation, yet it still had the highest percentage of successful attacks in the results published in August 2026 with the Claude in Chrome announcement. An attack reaches the model when the model sees it. Not every attack does, because in some cases the actions Claude takes mean it never encounters the malicious instructions.